**What are `left_mouse_down` and `left_mouse_up` good for? I skipped them while building my computer use handler.**

Spreadsheets are the case to implement them for. These two are the fine-grained mouse control actions of Claude's computer use tool, and together with modifier-key combinations they are the recommended way to select individual spreadsheet cells. Because your application executes every action Claude requests, a handler that lacks them leaves out the recommended method of cell selection.

Keep expectations modest even after adding them. Spreadsheet interaction is a listed limitation of computer use, and complex spreadsheet operations might still need multiple attempts. Verify the result afterward, and keep a person overseeing any task that requires perfect precision.